**roll-forward**

`roll-forward` is a skill in the Month End Closer plugin in the Claude marketplace. It builds a roll-forward schedule for a balance-sheet account, following the relation that beginning balance plus activity less reversals equals ending balance. Each component of the schedule is tied to the general ledger (GL). The skill is used for month-end close packages.